A tech lead has to explain to his team who actually looks at their code when they ask Claude for a pull request review. With Anthropic's code-review plugin (anthropics/claude-plugins-official), the `/code-review` command launches 4 agents in parallel, and each reviews the changes independently.

Agents 1 and 2 are sonnet agents. They audit the changes for compliance with CLAUDE.md, the repository's guideline files. Agents 3 and 4 are Opus bug agents that run alongside each other.

Every one of these agents is told the PR title and description, which the command says helps provide context on the author's intent. Each agent returns a list of issues, and each issue carries a description plus the reason it was flagged, for example "CLAUDE.md adherence" or "bug". The lead can summarize the split as two sonnet agents for written guidelines and two Opus agents for bugs.